To forecast how a patent-summary agent would behave on a new Claude model, a developer ran sample requests through the Messages API without setting an effort level, then updated the agent in Claude Managed Agents (beta) without one too, assuming that both would use the same level.

That assumption can be wrong. `effort` (C#, Go: `Effort`) sets the model's effort level and sits inside the agent's `model` value. When an update to a new model omits it, the old level is reset and a default level for the new model applies, if that model takes an effort level. This default might differ from the model's Messages API default.

Choose the level again for each new model, beginning with its recommended level, and send it explicitly. In Python, with `agent` as the retrieved agent and `"medium"` as an example:

```python
client.beta.agents.update(
    agent.id,
    version=agent.version,
    model={"id": "claude-opus-5-6", "effort": "medium"},
)
```